**Why editing settings doesn't bring Claude Code artifacts back**

If you changed a settings file to re-enable Claude Code artifacts (pages published to claude.ai) and nothing happened, look for a setting that takes priority. An administrator may have disabled the feature in managed settings, or a file passed with `--settings` may disable it. The environment is the third place to look. Settings files can't undo any of these three: managed settings, a `--settings` file, or the `CLAUDE_CODE_DISABLE_ARTIFACT` variable.